**Getting Claude's attention from a mod's background job**

A timer callback in a Claude Code mod runs between turns and doesn't start one by itself. When such a job discovers something that Claude should act on, it can begin a turn by submitting a prompt. The text normally arrives attributed to the mod, because a sentence naming the mod as sender comes before it. If the text should read as though the user wrote it, the option `asUser: true` leaves that attribution out. The JavaScript mods API method for this is `$.prompt.submit`, on the `$` object passed to each hook:

```javascript
$.prompt.submit({ text: 'Fix the broken build.', asUser: true })
```